Forty repositories share one automated review budget at Oskar's company, and he suspects that two or three of them account for most of it. His workaround has been to ask each team lead for a guess.

The **Repository breakdown** section of the Claude Code Review analytics dashboard answers this per repository. At claude.ai/analytics/code-review, it lists each repository's count of PRs reviewed, comments resolved, and review runs, along with an estimated cost. It also offers a per-PR view, so Oskar can go from a busy repository down to individual pull requests.

He should read the costs as estimates. They are calculated at list price, before any discounts or credits, and they cover only reviews that Claude posted on a pull request. When he needs the amount actually invoiced, the Anthropic bill is the reference.